A hiking safety app types out Claude's advice on snake bites and bad water as the words arrive. Its developer wants a second model to step in when the first refuses, and assumes that this means holding back every answer until it is complete. A prototype built that way leaves hikers looking at a spinner.

That buffering is unnecessary. On the Claude API, server-side fallback, in which another model takes over a response on the server, works together with streaming. Text can be shown as it streams in, even when the takeover happens partway through the response. The Claude Platform example "Streaming a response with server-side fallback" gives a sample and its result: it shows text while it streams, marks the point where another model takes over, and finds the model that answered. The hiking app can keep its live display and adopt that sample's handling.